A field engineer on a metered satellite link set `CLAUDE_CODE_DISABLE_NONESSENTIAL_TRAFFIC` months ago, and a weather-lookup add-on he had installed went quiet. After he updated Claude Code, the add-on began sending requests again.

The add-on is a mod, a plugin that runs code inside Claude Code, and it makes requests through `$.http.fetch`. Before Claude Code v2.1.288, the variable stopped every mod's `$.http.fetch` request. From v2.1.288 on, it stops only the mods built into Claude Code, plus any `$.http.fetch` request that carries the session's Anthropic credentials. Mods that an organization or its users install can still make ordinary requests.

To silence users' mods across a fleet, an administrator sets `allowManagedModsOnly` on the built-in guard in managed settings, or hooks `http.fetch` in a policy mod and refuses those requests, adding a `.catch` handler that also refuses.